**Tired of moving the cache marker by hand**

A language tutoring app holds conversations that run for dozens of turns. The developer uses prompt caching on the Claude API, which reuses a cached prompt prefix from a recent request. Before each call, her code removes the cache marker from an older message and attaches it to the newest one, and this bookkeeping has caused bugs.

Automatic caching on Claude Platform does that job. It is prompt caching with one top-level `cache_control` field. The cache breakpoint, the marker for what gets cached, goes on the last cacheable block and moves forward as the conversation grows.

She can delete the marker-moving code and set `cache_control` once at the top level of each request. The alternative, explicit cache breakpoints, puts `cache_control` on individual content blocks for choosing exactly what is cached.